A workspace that uses a customer-managed encryption key can see a Claude Messages API request fail with status 503 because the key was out of reach. Retrying comes first, and a persistent failure calls for confirming the key's availability in the key management service or contacting Anthropic support. The code for this is `cmek_key_unreachable`. A key that is disabled or revoked produces a different error, `cmek_key_disabled`, with HTTP status 400.